**Finance report on token consumption: which API?**

*We have a Claude Console organization for our product and a Claude Enterprise organization for staff. Finance wants token usage and cost. Do I go to the Claude Code Analytics API for one and the Enterprise Analytics API for the other?*

For token usage and cost data, go to the Usage and Cost Analytics API. It serves both Claude Console and Claude Enterprise organizations, so the same API fits both halves of your report.

The two you named are product analytics APIs. The Claude Code Analytics API centers on daily Claude Code productivity, and the Claude Enterprise Analytics API on engagement and adoption across Claude products. On the Enterprise side, an Analytics API key (one with the `read:analytics` scope) already works with the Usage and Cost Analytics API.